Routine tokens for Claude Code get special handling when you audit credentials in a Claude Managed Agents (beta) `limited` sandbox. They are the tokens that code sends to `/v1/claude_code/routines/` URLs, and they should never be tested, since a valid request starts a run. Ownership follows the routine: the token belongs to the claude.ai organization that owns it. Switch to that organization and read the Organization ID in claude.ai > Settings > Account, or ask the routine's owner. Even when that organization is trusted, its routine token counts as another organization's key.